**How to plan a model switch in a Claude conversation**

Changing Claude models partway through a conversation takes one edit: a new model ID. Continue sending the whole conversation, leave the thinking blocks in place, and don't maintain one history per model. Before shipping the switch, work through three checks.

1. **Find out whether the new model reads the old model's thinking.** Models read only some other models' thinking blocks, and moving to a more capable model doesn't guarantee that the reasoning carries over. As one case, Claude Opus 5.5 can't read blocks from Claude Fable 5.1. The relationship is one-way in that pair: a conversation that returns to Fable 5.1 has its Fable blocks read again, along with the block Opus 5.5 wrote.

2. **Review the thinking setting.** If the request uses a thinking type that the new model doesn't accept, the Claude API returns a 400 error.

3. **Hold the system prompt, tools and earlier messages constant.** Preserved thinking is the feature that governs whether a model can use thinking blocks sent back from earlier turns. Models that have it run a prefix check, which fails a block when `system`, `tools` or a prior message has changed, and a request that fails can get a 400 error. One exception applies to this rule: a switch to a model that doesn't accept system messages.

That exception deserves attention even when you have no such model in your plan, because any switch can pick one. Switches also happen outside your code, through a router, a fallback after a refusal, or a server-side fallback.